**Q: So I'm building a little dashboard for our Claude Managed Agents sessions, and I thought it would be fun to have a panel showing the agent's reasoning. I can see `agent.thinking` events coming in, but I can't find any words in them. Am I parsing them wrong?**

Your parser isn't dropping anything. In a Claude Managed Agents session, the `agent.thinking` event is a progress signal, and it carries no thinking text. Despite the name, it holds none of Claude's reasoning, so it can't fill a panel like the one you describe.

A good use for the event is a status indicator, such as a "Thinking" label that shows activity in the session. Changing the agent's thinking settings isn't a way around this: Managed Agents sets the thinking configuration, and an agent has no `thinking` field.